Handing the outage channel of a public-library catalog vendor over to manual administration looked like a one-block edit. Then the developer noticed two more resources tied to that Slack channel and nearly deleted them as leftovers.

Both are `anthropic_beta_claude_tag_bundle_target` resources from Anthropic's Terraform provider. Each attaches a Claude Tag Bundle, and destroying one detaches its Bundle. The `removed` block written for the channel doesn't protect them. Every attachment needs a `removed` block of its own with `destroy = false`:

```hcl
removed {
  from = anthropic_beta_claude_tag_bundle_target.catalog

  lifecycle {
    destroy = false
  }
}
```

After writing one such block per attachment, plus the channel's own, the developer runs `terraform apply`. The Claude Tag API that these resources call is a beta for Claude Enterprise organizations only.